Page-token pagination in Anthropic's Compliance API takes a `page` request parameter, whose value is returned as `next_page`. It applies to organizations, projects, project attachments, users, roles, role permissions, groups, and group members, where sort order is specific to each endpoint. Local and remote sessions use it too, newest first, as do session messages, oldest first by default. Files have no pagination and are fetched one at a time by ID.